# Worked example: finding the minimum Claude Code version for a Bedrock setup

A team runs Claude Code against Bedrock and wants to know the oldest release that contains every feature in its setup. The method is to date each feature and take the latest.

1. **Bedrock API key.** The team supplies it through `AWS_BEARER_TOKEN_BEDROCK`, an environment variable added in version 1.0.51 (July 11, 2025).
2. **AWS token refresh.** Some members sign in with `aws sso login`. Version 1.0.53 (July 18, 2025) added two helper script settings: `awsAuthRefresh` for foreground operations like that login, and `awsCredentialExport` for background operation with an STS-like response. The login case calls for `awsAuthRefresh`.
3. **MCP servers.** The configuration for the team's MCP (Model Context Protocol) servers expands variables, supported since 1.0.48 (July 10, 2025). The servers use MCP server instructions, added in 1.0.52 (July 18, 2025), and the team relies on the improved health status display that `claude mcp list` got in 1.0.58 (July 23, 2025).
4. **Hook commands.** These read `CLAUDE_PROJECT_DIR`, also introduced in 1.0.58.
5. **Launch options.** Version 1.0.61 (July 25, 2025) added the `--settings` flag for loading settings from a JSON file, `CLAUDE_CODE_AUTO_CONNECT_IDE=false` for disabling IDE auto-connection, and `CLAUDE_CODE_SHELL_PREFIX` for wrapping the Claude and user-provided shell commands that Claude Code runs. The team starts sessions this way:

```
CLAUDE_CODE_AUTO_CONNECT_IDE=false claude --settings team-settings.json
```

The latest release on the list is 1.0.61, so that is the minimum. If the team also wanted the `disableAllHooks` setting, the answer would rise to 1.0.68 (August 4, 2025), which added it.